An economist's firewalled server connects to Claude without trouble, yet every attempt to add a Python or R library on it fails.

In Claude Science (in beta, on paid Claude plans), a server you connect is called your own compute. Behind a firewall, the connection needs outbound HTTPS to `api.anthropic.com`, `platform.claude.com`, `claude.ai`, and `downloads.claude.ai`. Installing packages needs more, so she asks her network team to also allow these:

```
pypi.org
files.pythonhosted.org
conda.anaconda.org
cran.r-project.org
github.com
*.githubusercontent.com
```

The last entry is a wildcard pattern and should be copied with its leading `*.`. If the firewall can't allow these sites, she can connect the server over SSH instead.